NVIDIA OpenShell gives each sandbox its own supervisor, and those supervisors have to dial the gateway. Under Docker Desktop they do so on the network of its Linux VM, which Docker Desktop treats as the host network. The Docker setup of Anthropic's openshell-policy quickstart (claude-quickstarts repository) places the OpenShell gateway container on that same network, with mTLS, or mutual TLS, required for connections.